# Questions a team asks before adopting dynamic workflows

*Dynamic workflows are a Claude Code feature in which Claude writes a JavaScript orchestration script and the Workflow tool runs it in the background, spawning subagents.*

**We reach Claude through a cloud provider. Can we use them?**
Yes, if that provider is Amazon Bedrock, Google Cloud's Agent Platform or Microsoft Foundry. Dynamic workflows also work with Anthropic API access and on all paid plans.

**Our application is written in Python, and the script is JavaScript. Is that a problem?**
No. Claude writes the JavaScript. Your Python code uses the Claude Agent SDK, which bundles and drives the Claude Code CLI. Dynamic workflows are part of that runtime, so a workflow can be launched straight from Python, provided `claude-agent-sdk` is 0.2.90 or later.

**How do we know that every item gets checked the same way?**
The plan is held in code and not in a model's context window. Each item passes through the same logic, and a verification step runs because the script calls for it.

**How large can a run be?**
One run can coordinate dozens to hundreds of agents, up to a cap of 1,000.

**Can we inspect what Claude planned?**
The orchestration script is a file, so anyone on the team can open and read it.

**Can we reuse a workflow that went well?**
Yes. Save the script, edit it if something should change, and re-run it. Each run spawns many subagents, which use substantially more tokens than a single-agent session.